**Q: What is catalog-listings in the commerce-agents repo?**

It is a skill of the merchant agent, the back-office agent in Anthropic's GitHub repository anthropics/commerce-agents, and it lives at `merchant-agent/skills/catalog-listings/SKILL.md`. Its job is creating and improving listing content. That covers titles, descriptions, attribute completeness, categorization fixes, image callouts written as text, and edits made from material the operator supplies. It also handles content-quality audits and bulk fixes across many listings. The skill's own description marks one boundary: "Not needed for questions about how a listing is performing." A question about a thin description belongs to this skill, while a question about a listing's performance does not.